**Q: Do image blocks in a deployment's initial user message have a title or context, or anything else I can read from Terraform?**

They have neither a title nor a context. In the `anthropic_beta_deployments` data source of the Anthropic Terraform provider, an `image` block under `items.initial_events.user_message.content` has a single read-only attribute, `source`, which is the source of the image data. That `source` is a nested object whose variants are `base64`, `file` and `url`.

A `document` block in the same content array has more attributes, since it carries `context` and `title` in addition to its own `source`. For an image, everything the data source reports is under `items.initial_events.user_message.content.image.source`.